**Which argument values get Base64-encoded in MCP headers**

A newline, surrounding spaces or non-ASCII text each force Base64 when a Model Context Protocol (MCP) client mirrors a tool argument into an HTTP header. The argument `"line1\nline2"` travels as `Mcp-Param-Text: =?base64?bGluZTEKbGluZTI=?=`, and `" padded "` travels as `Mcp-Param-Text: =?base64?IHBhZGRlZCA=?=`. The greeting `"Hello, 世界"` becomes `Mcp-Param-Greeting: =?base64?SGVsbG8sIOS4lueVjA==?=`. By contrast, `"us-west1"` is plain ASCII and appears directly as `Mcp-Param-Region: us-west1`. These results come from the value encoding rules of the Streamable HTTP transport in protocol version 2026-07-28.